**What happens when a long Managed Agents session nears max context**

A session in Claude Managed Agents, meaning a running agent instance inside an environment, builds up history as messages and tool calls go back and forth. As that history gets close to the maximum context, the API steps in automatically and condenses it, which keeps the conversation with the agent going. This behavior comes built into sessions and is called context compaction.